During a late shift, an on-call engineer learns that a release dashboard missed several updates from Jira Cloud that afternoon. She needs to know whether Jira tried to send those notifications and could not get them through.

Jira Cloud sends such notifications as webhooks, and its REST API has a call for the ones that went wrong. The endpoint reference in the jira-api skill of the claude-tag-plugins repository lists it as returning recent failed deliveries:

```
GET /rest/api/3/webhook/failed
```

The request goes to the site's base address, written `${JIRA_BASE}` in the reference (for example `https://your-domain.atlassian.net`), with an `Accept: application/json` header. Because the call covers recent failures, it suits her question about this afternoon. It sits alongside `GET/POST/DELETE /rest/api/3/webhook`, which manages dynamic webhooks, and `PUT /rest/api/3/webhook/refresh`, which extends their expiry.